"Rhetorical Sophistication and Sustained Argument" is the grades 9–12 English language arts band in Anthropic's `k12-lesson-plan-creation` skill. Its typical arc, to be scaled to the teacher's request, runs Launch → Close Reading → Academic Discussion → Craft & Language → Writing Task → Formative Check. In the Launch, students write independently on a precise, genuinely arguable question, with no discussion yet. In the Formative Check, they assess their own opening argument and consider what evidence they would add or revise.